**If we add more servers, do we get more requests?** I run infrastructure for a backend that calls Claude Managed Agents. My plan was to scale from 2 instances to 10 and let each one send 300 create calls a minute.

That plan would overshoot, because the limits are set for each organization. The create limit of 300 requests per minute (agents, sessions, environments and similar) and the read limit of 1,200 requests per minute (retrieve, list, stream and similar) belong to the organization as a whole. Ten instances in one organization share those totals. Split evenly, each would get 30 creates and 120 reads per minute. Spend limits and usage-tier rate limits, also at the organization level, apply too. Managed Agents is a beta feature.